A craft brewery's app recommends beers with similar tasting notes. The prototype is a Python script, the production server is TypeScript, and the developer wonders whether both can turn notes into comparable numbers.

Those numbers are embeddings, numerical representations of text that measure semantic similarity. Anthropic has no embedding model of its own, and Claude Platform's embeddings guide covers Voyage AI by MongoDB as one third-party provider. Voyage AI returns embeddings in three ways: the official `voyageai` Python package, an official TypeScript client, and plain HTTP requests to the Atlas Embedding and Reranking API.

A model API key from MongoDB Atlas adds one condition to each client library. The prototype needs `voyageai` version 0.3.7 or later, and the server's TypeScript client needs its `environment` option set to `https://ai.mongodb.com/v1`.